**Self-checking an MCP server that runs over HTTP**

An MCP server that is served over HTTP is verified with a self-check script just as a stdio server is, but the connection step differs. Anthropic's mcp-builder skill, in its guide for the MCP TypeScript SDK v2, gives two steps. The first is launching the server with `TRANSPORT=http npm start`. The second is pointing the script's client at `http://127.0.0.1:3000/mcp`, dropping the stdio client transport in favor of one imported from `@modelcontextprotocol/client`:

```typescript
new StreamableHTTPClientTransport(new URL("http://127.0.0.1:3000/mcp"))
```